**Q: I saw that `/review-commerce-agent` records "identity and credentials" in `CLAUDE.md`. So it writes my keys into that file?**

No. The command's instruction is explicit: "Record the auth mechanism, never a credential." Step 2 of this commerce-builder command (anthropics/commerce-agents) writes the agent map into the project's `CLAUDE.md` under this heading:

```
## Commerce agent decision record
```

The fields match those `/scaffold-commerce-agent` writes, among them role, language, the systems behind each backend method, identity and credentials, sessions, checkout handoff for a shopping agent, approval surface and `require_host_approval` for a merchant agent, flows covered and memory. Two other plugin commands, `/add-commerce-flow` and `/author-commerce-evals`, read this record.